**Decision guide: is the merger-model skill the right tool?**

*Does the job involve an acquisition's effect on earnings?* The merger-model skill, found in the investment-banking plugin of Anthropic's GitHub repository anthropics/financial-services, is built for accretion/dilution analysis of M&A transactions, which shows whether a deal raises or lowers earnings per share (EPS). It suits three situations: weighing a potential acquisition, preparing merger consequences analysis for a pitch, and advising on deal terms. It covers pro forma EPS impact, synergy sensitivities and purchase price allocation.

*How is it invoked?* Its trigger phrases are "merger model", "accretion dilution", "M&A model", "pro forma EPS", "merger consequences" and "deal impact analysis".

*Is the acquirer data available?* Claude gathers the acquirer's name, current share price, shares outstanding, last-twelve-month (LTM) and next-twelve-month (NTM) EPS in GAAP and adjusted form, P/E multiple, pre-tax cost of debt, tax rate, balance sheet cash and existing debt.

*What if the target is not public?* The target's share price and shares outstanding are requested only if it is public. The other target inputs allow alternatives: LTM and NTM EPS or net income, and enterprise value or equity value. The company name is gathered as well.

*Is the question how much synergy the deal needs?* The skill answers this with breakeven synergies, defined as the smallest amount of synergies that leaves the deal EPS-neutral in Year 1.